After a week of trying a docs search tool in one repository, Oyelaran, a backend developer, wants it available more widely in Claude Code. He looks for a setting that would promote the existing entry and finds none.

In Claude Code, an MCP server (an external tool connection using the Model Context Protocol) gets its scope when it is added, and that scope is fixed. Changing it means removing the entry and adding it again at the new scope. He first removes the `local` entry, which is private to him and limited to this project, so that the server ends up with only one definition:

```bash
claude mcp remove claude-code-docs --scope local
claude mcp add --scope user --transport http claude-code-docs https://code.claude.com/docs/mcp
```

The second line re-adds it for all his projects. Using `--scope project` instead would share it with his team. If the local entry is already gone, he skips the first line.